Beatriz runs a news-monitoring agent built on the Claude Agent SDK inside Anthropic's sandbox-runtime, with a short list of allowed domains. She has told her editor that nothing can leave for any other host. A teammate asks how the sandbox actually knows where an encrypted request is going.

By default, the sandbox-runtime proxy enforces its allowlist using the hostname the client supplies. It doesn't terminate or inspect TLS-encrypted traffic. As a result, code running inside the sandbox can potentially use domain fronting or similar techniques to reach hosts outside the allowlist, so Beatriz's promise was too strong. If her threat model requires stronger guarantees, she should use a TLS-terminating proxy that inspects traffic, so that enforcement doesn't rest on the hostname alone.